`config` and `handler` are the two exports of the `forward_bugs_to_engineering` example template in the email-agent demo (anthropics/claude-agent-sdk-demos, TypeScript). An action template describes a one-click chat operation. `config`, typed `ActionTemplate`, holds the metadata and parameter schema. `handler` is the async function that runs the action: it receives the parameters and an `ActionContext`, and it resolves to an `ActionResult`. All three types come from `"../types"` through a type-only import.

```typescript
import type { ActionTemplate, ActionContext, ActionResult } from "../types";

export const config: ActionTemplate = {
  // id, name, description, icon, parameterSchema
};

export async function handler(
  params: Record<string, any>,
  context: ActionContext
): Promise<ActionResult> {
  // ...
}
```